A body larger than 1,048,576 bytes (1 MB) can make a Claude Tag request to a non-S3 AWS service fail on a federated connection. Agent Proxy hashes the body itself when no content hash comes with the request, and it refuses anything above that size. The AWS CLI and SDKs supply the hash for S3, though usually not elsewhere. Claude can shrink the body below 1 MB, put large data in S3 and pass a reference, or use a tool such as `curl` to send the body's hex SHA-256 in this header:

```
x-amz-content-sha256
```